The closing-checklist skill, in the corporate-legal plugin of Anthropic's claude-for-legal repository, tells Claude to offer a dashboard when the checklist has more than about 10 items, or any time the user asks. The offer is shaped for closing work and has three parts: counts by status (done, in progress, not started, at risk), a critical-path view grouped by workstream, and a sortable grid showing item, owner, due date and days-to-due.